`Remote session not found.` is the 404 `not_found_error` that the Claude Compliance API returns from `GET /v1/compliance/apps/sessions/remote/{session_id}/messages`. Remote sessions run in the cloud. The error occurs when the `cse_...` session does not exist or has been deleted, when it belongs to an organization the key cannot read, or when its `status` is still `pending`, since a pending session has no transcript yet.